**Q: Our self-hosted Agent Proxy runs as a pod in the same cluster as the Claude Code runners. I was going to put its Service's cluster IP in the egress policy's `ipBlock`. Is that the way?**

It isn't. The Service's cluster IP belongs only in the runner's hosts entry (`hostAliases` in the pod template). For a proxy pod in the same cluster, edit `claude-runner-egress`, the NetworkPolicy that restricts runner traffic, and replace the `ipBlock` with a `namespaceSelector` that matches the proxy's namespace. Set the `egress` port to the port the proxy pod listens on. With a namespace named `agent-proxy`, that part becomes:

```yaml
  egress:
    - to:
        - namespaceSelector:
            matchLabels:
              kubernetes.io/metadata.name: agent-proxy
      ports:
        - port: <port-the-pod-listens-on>
          protocol: TCP
```

The self-hosted Agent Proxy is in public beta.